Before recommending a tool to colleagues, a staff trainer at a logistics firm likes to know what will happen from the first message to the last. He is considering a plugin that finds courses for people and wants to describe the sequence accurately in a team note.

For Learn with Coursera, a plugin in the Claude plugin marketplace, the sequence has three steps. First, it diagnoses the user's needs by asking about topic, familiarity and preferred format. Second, it searches Coursera's catalog in real time and delivers matching content. Third, a step called Path Finder reviews course curricula and recommends a concrete next step.

His note can therefore list the order as diagnose, search and deliver, then Path Finder. It should add that the Coursera connector must be enabled for the catalog search and content delivery to work.